**Q: I trade derivatives and usually begin the day hunting for unusual activity. Does OKX-Global-ATK-Simple offer any screening, or do I have to name each instrument myself?**

Screening is part of what it does. The OKX-Global-ATK-Simple connector, which gives Claude read-only access to the OKX crypto exchange, can screen the market for top movers and for OI anomalies. OI is short for open interest, a figure that the connector can also query directly. Alongside the screening, the plugin's Claude marketplace listing says it can "track smart-money signals from top traders." So a morning check through Claude could cover the biggest movers, unusual open interest and the signals coming from top traders.